A Python program that needs to start an MCP (Model Context Protocol) server itself and exchange messages with it over stdio does not have to spawn the process by hand. In the MCP Python SDK (2.4.0 or higher), `Client` handles three jobs: running the server as a subprocess, communicating over its standard input and output, and settling on a protocol version. What it needs for this is a description of the start command, supplied as a `StdioServerParameters` object.

```python
server_params = StdioServerParameters(command=server_command[0], args=server_command[1:])
self.client = await self.exit_stack.enter_async_context(
    Client(
        server_params,
        mode="auto",
        client_info=Implementation(name="mcp-client-python", version="1.0.0"),
    )
)
```

In this code, `self.exit_stack` is an `AsyncExitStack`.